Out of long habit, a senior frontend developer annotates his callback whenever he strips empty values from an array, so that the compiler knows what remains. In the Eval-Driven Agent Development workshop (GitHub repository anthropics/cwc-workshops), he finds that the project's rules say otherwise.

The TypeScript style rules in the workshop's CLAUDE.md, written for Claude, forbid explicit type guard signatures on predicates. A type guard signature is the `x is Foo` annotation that declares what type a value has when the function returns true. This form is ruled out:

```ts
.filter((x): x is Foo => x !== null)
```

This form is the one to write:

```ts
.filter((x) => x !== null)
```

The file gives its reasoning: the latest TypeScript versions infer type guards, so the plain version is enough, and it is more type safe.